**Artifact titles and tab icons in Claude Code**

The title and browser-tab icon of a Claude Code artifact (a live page published to claude.ai) are chosen by Claude. The icon matches what the page is, for example a chart or a calendar. The title is displayed in two places beyond the page: your gallery of artifacts on claude.ai and shared links. If you want a particular title or tab icon, ask Claude for it.